The oncall memory in the claude-tag-oncall plugin for @Claude Tag in Slack is the shared workspace file of team oncall notes, and its edits are controlled. Setup saves only after a person confirms its report. Later, Claude may itself append dated reference lines: a newly available connector, a recurring alert and its usual cause, a Lesson: line an investigation earned, a Routines entry, a hygiene proposal the team declined, or a playbook entry's hit and miss counts. Rules and policy lines (safety rules, alert-investigation exceptions, escalation, severity) change only when a person asks and confirms.